**Which addresses Claude Code clones as a git marketplace**

Several address styles make `claude plugin marketplace add` clone a repository under the `git` source type. An SSH address written `user@host:path[.git][#ref]` is cloned over SSH. HTTP or HTTPS URLs qualify if they end in `.git[#ref]` or contain `/_git/`, and Azure DevOps URLs are included. For `https://github.com/owner/repo` and `https://gitlab.com/namespace/project`, or their `http://` equivalents, Claude Code appends `.git` itself before cloning. Nested subgroups on `gitlab.com` also work:

```bash
claude plugin marketplace add https://gitlab.com/group/subgroup/project
```